# Worked example: three identity questions from one Claude Enterprise administrator

Priya administers a Claude Enterprise organization. Over time she has three identity questions, and each one leads to a different article in the Claude Help Center's identity management documentation.

**Question 1: "What should I know before I turn this on?"** Priya has not yet enabled single sign-on (SSO), and she has not enabled provisioning through JIT or SCIM, the two provisioning options for a team. The article written for this stage is "Important considerations before enabling single sign-on (SSO) and JIT/SCIM provisioning". She reviews it first, since it addresses the period before SSO and provisioning are switched on.

**Question 2: "How does the SCIM sync actually work?"** Later, having chosen SCIM, she wants an explanation of the sync itself. "How SCIM sync works for Enterprise organizations" is the match. It is written about Enterprise organizations, which is the kind of organization Priya manages.

**Question 3: "We are changing providers. Where is that covered?"** Her company then decides to replace its Identity Provider, abbreviated IdP. The Help Center covers this change in "Switch to a different Identity Provider (IdP)", so she opens that article.

Her three questions came at different points: before enabling SSO and provisioning, while working with SCIM sync, and when leaving one IdP for another. All three articles are listed in the same collection, "Identity management (SSO, JIT, SCIM)".